**I'm new to this. How much can I send to Claude Opus 4.8, how long can its answer be, and can it handle pictures?**

Claude Opus 4.8 has a context window of 1M tokens, which is roughly 555k words on the current tokenizer (the component that splits text into tokens). Its output is capped separately: a response on the synchronous Messages API can be up to 128K tokens long.

Pictures work in one direction. The model accepts both text and images as input, and it produces text as output. You can therefore send a screenshot along with a question and get a written answer, but the reply will not be an image.

The 128K figure is the synchronous limit. The Message Batches API offers up to 300k output tokens for this model through a beta header.